**Q: Got a client ID from the Console. That means my Linked billing app is set up, right?**

A client ID is only the first of five pieces. In the Linked billing beta, where customers pay for Claude usage through their own Claude organization, a fully set-up app has:

1. A client ID.
2. Client authentication, which proves that requests to `auth.claude.com` come from your app.
3. An operator service account, the non-human account in your organization that bills linked customers.
4. A default workspace, where requests made with a customer's own access token run.
5. A decision from you on whether to get refresh tokens.

A new app also starts in testing, so only people on its **Test users** list can link it until it is live.